Where does a TypeScript client find its Claude API credentials if the constructor receives no arguments? The Anthropic TypeScript SDK falls back to the environment variable `ANTHROPIC_API_KEY`, which is the default for the `apiKey` option:

```typescript
const client = new Anthropic();
```

Supplying the key may not be the whole setup. A personal key or service account key that is scoped to the organization also needs a workspace named on requests, and the workspace ID travels in the request header `anthropic-workspace-id`.